**Output required from a Claude Code `command` plugin source**

The shell command in a `command` plugin source in `marketplace.json` must print exactly one line on stdout, the absolute path of the plugin directory, and exit 0 within `timeout` seconds (60 by default). By the time it exits, the directory has to hold the complete plugin. The path can differ from one run to the next. Claude Code fails the install or update when the command exits non-zero, runs longer than `timeout`, or prints anything other than one absolute path.